**I've shipped plenty of backend services, and testability is my first concern. Which is easier to put under test with Claude, a workflow or an agent?**

A workflow, by a wide margin. A workflow is a predefined series of calls to Claude, so you know each exact step, and that makes it far easier to evaluate and test than an agent. Its execution is also more predictable and reliable.

An agent is different because Claude is given basic tools and chooses its own plan, so you often don't know which series of steps it will run. With a three-step workflow that extracts data, classifies it, and writes a summary, you know all three steps in advance and can evaluate each of them.